**Where to find guidance on Claude Code plugin hooks**

A developer who wants help building hooks for a Claude Code plugin, especially with the advanced prompt-based hooks API, can find it in the anthropics/claude-plugins-official repository on GitHub. That repository holds the plugin-dev toolkit, a set of seven skills for developing Claude Code plugins. The one that covers how to create and implement hooks is named `hook-development`, and its frontmatter gives its version as 0.1.0.